`environment_archived_error`, `agent_archived_error`, `vault_not_found_error` and `session_rate_limited_error` are example values of `error.type` in Claude Managed Agents (beta). They show up on a `deployment_run`, the record written for each scheduled or manual trigger attempt of a deployment, when that attempt failed and has no `session_id` to report. The four are examples, not a complete set of the possible values.